Anthropic's `k12-lesson-differentiation` skill, in its `rendering/claude-artifact.md` instructions, assigns formats to the two kinds of document it produces. Each tier worksheet is a page students write on, so it becomes Design pages on the lesson's Design canvas. The teacher plan is a plan an adult reads, so it becomes a Claude Doc when Claude Docs functionality is available. Without Claude Docs functionality, the skill tells Claude to make every document Design pages, the teacher plan included.